Customers of a home-network troubleshooting bot sometimes wait longer for one reply in the middle of a chat, yet the logs contain no errors. The slow replies line up with moments when the bot's router moved the chat off Claude Fable 5.2.

When a conversation leaves Claude Fable 5.2 for another model, Claude Fable 5.1 included, the Messages API drops any thinking blocks (the earlier reasoning) that the receiving model can't read. Three things can trigger such a move: a router switch, a client-side retry, or a classifier refusal fallback. No error appears because the request succeeds, and the dropped input tokens aren't billed. The receiving model has to work without that reasoning, which can raise both cost and latency on the first turn after the switch. Sending the `thinking-binding-controls-2026-08-01` beta header makes the drops visible in `input_transformations`.